Stream events without text are how the Claude API keeps a connection open while Claude thinks. An empty `thinking_delta` is one example:

```json
{"type":"thinking_delta","thinking":""}
```

A client or proxy whose timeout waits for text can expire during this phase even though events keep coming. There are two fixes: restart the timer whenever any event arrives, or make the timeout longer.